**Agentforce ADLC: an overview of the plugin**

Agentforce ADLC is a plugin listed in the Claude marketplace on claude.com. Its name refers to the Agentforce Agent Development Life Cycle, and its listing describes the work it covers with seven verbs: author, discover, scaffold, deploy, test, secure, and optimize. The object of that work is the .agent file, the file format for Agentforce Agent Script. The plugin packages three kinds of components: skills, agents and hooks.

*Skills.* There are seven, and each name begins with `agentforce-`. They are agentforce-architecture-analyze, agentforce-bot-upgrade, agentforce-d360-analyze, agentforce-generate, agentforce-observe, agentforce-persona-generate and agentforce-test.

*Agents.* Four agents carry the `adlc-` prefix, and each has its own role. The adlc-author agent takes requirements and writes Agentforce Agent Script (.agent) files from them. Described as a platform engineer, adlc-engineer scaffolds Flow/Apex metadata and deploys agent bundles. The adlc-orchestrator agent is a plan-mode orchestrator for the Agent Development Life Cycle. Finally, adlc-qa tests Agentforce agents and optimizes them based on analysis of session traces.

*Hooks.* Two hooks are included, and they are defined by their timing relative to a tool call. PreToolUse runs before the call, and PostToolUse runs after it.

Several of the life cycle verbs match the agents' descriptions directly. Authoring corresponds to adlc-author, scaffolding and deployment to adlc-engineer, and testing and optimization to adlc-qa.